**We run two clusters, one upgraded with Helm directly and one synced by Argo CD. Does the "force" flag go on both when correcting the tunnel domain?**

Only on the one without Argo CD. For a Claude Enterprise MCP tunnel whose server certificate setup issues, correcting a domain or ID means removing the stored domain and rerunning setup, and the two tools trigger that differently.

On the direct Helm install, add the flag after `-f values.yaml` in the `helm upgrade` command:

```bash
-f values.yaml --set setup.force=true
```

On the Argo CD install, leave `setup.force` out and start a full sync, which runs setup. Earlier in the correction, you turn off automated sync, record `setup.skip` and set it to `false`. Both settings are restored at the end.